**Claude Haiku 5.5 inputs, outputs, and cutoffs**

Claude Haiku 5.5 reads two kinds of input, text and images, and it produces text as output. Its two cutoff dates coincide. The training data cutoff is June 2026, and so is the reliable knowledge cutoff, which marks the date through which the model's knowledge is most extensive and reliable.